Which teams used to get which kind of seat? Farida, who manages software purchasing at an architecture practice, needs the answer after IT removed the company's old login connection for Claude. The assignments were driven by staff groups, and those rules are gone.

Her IT colleague can pull them from Claude's Compliance API activity feed:

```
GET /v1/compliance/activities?activity_types[]=org_idp_connection_deleted
```

The `org_idp_connection_deleted` activity records an identity provider connection being removed from the parent organization. Its optional `seat_tier_mappings_removed` array lists the group-to-seat-tier mappings that were removed with the connection. Every entry has `idp_group_name`, `seat_tier` (the seat tier that members of the group were given), `organization_id` and an optional `organization_uuid`. Pairing `idp_group_name` with `seat_tier` gives Farida the list she wanted. Role mappings are reported separately, in `role_mappings_removed`.